**Managed Agents session is idle, `user.message` gives 400. Why?**

Check the `stop_reason` on the `session.status_idle` event. In Claude Managed Agents (beta), `requires_action` means that a thread is waiting on your client, and a `user.message` sent in that state is refused with 400. You can hit this after a `user.interrupt`, because tool calls from the threads of a workflow run (a background multi-agent program that the agent started) might still be unanswered.

Answer those calls first, with a `user.tool_confirmation` for calls that ask for confirmation and a `user.custom_tool_result` for allowed custom tool calls. Then send your message. There is one exception: a session with async tools can accept the message while calls are still open.